**I want to dump our Claude Tag Bundle credentials to a report. Which fields will I see, and will tokens end up in it?**

No tokens will come from the API, since no response from the Claude Tag API (beta, Claude Enterprise organizations only) holds a credential's secret. Each `bundle_credential` object carries `id`, `bundle_id`, `display_name`, `allowed_hosts`, `path_prefixes`, `auth`, `read_only`, `last_used_at`, `created_at` and `updated_at`.

For a `bearer` credential, `auth` gives the type and the header names, with no values:

```json
{
  "type": "bearer",
  "headers": [{ "name": "Authorization" }]
}
```

Have your report handle `null` in `last_used_at`, which is its value on a credential that was just created. The report can't serve as a backup either, because secrets can't be read back.